**Async queries inside Jupyter and nested event loops**

Jupyter already has an event loop running in the background. When notebook code starts another event loop for async queries, the two become nested, which is normally disallowed. The Claude Cookbook's multi-document agents notebook, a LlamaIndex recipe in Python published on March 2, 2024, gets around the restriction by running `import nest_asyncio` followed by `nest_asyncio.apply()`. Code from the recipe that runs outside a Jupyter notebook does not need those two lines.